When an RBAC (role-based access control) Group should no longer have its own Claude Code managed settings, one DELETE request to the Claude API removes them. The same request takes the group out of `rbac_group_order`, so the group leaves the organization's group order along with its settings.

```
DELETE /v1/organizations/claude_code/managed_settings/rbac_groups/{rbac_group_id}
```

This beta endpoint is known as Delete RBAC Group Claude Code Managed Settings.